**Condition-driven work outside the interactive terminal**

Whether you use Claude Code through Remote Control, in the desktop app, or non-interactively with the `-p` flag, you can have Claude continue turn after turn toward an end state without prompting each step. An example end state is a migrated module whose call sites all compile and whose tests pass. All three of those environments support the command that sets such a condition, which is `/goal`.